Checking designs against Brex's standards automatically is the job of a Figma plugin that was made by a content designer rather than an engineer. Its author, Brex Senior Content Designer Andy Reed, told Anthropic in an article dated October 30, 2025 that the tool he used felt like having "the world's best intern." That tool was Claude Code, the agentic coding solution offered by Anthropic.